**The environment variables of a Zoom Meeting SDK integration in Unreal**

The Zoom plugin is a partner-built Claude plugin, kept in the GitHub repository anthropics/knowledge-work-plugins, for planning, building and debugging Zoom integrations. One of its references covers the environment variables used when the Zoom Meeting SDK is integrated into Unreal. Six variables are listed: `ZOOM_SDK_KEY`, `ZOOM_SDK_SECRET`, `ZOOM_MEETING_NUMBER`, `ZOOM_MEETING_PASSWORD`, `ZOOM_ROLE` and `ZOOM_ZAK`. For each one, the reference records whether it is required, what it is for and where its value is found.

Two of the six are credentials of the Meeting SDK app, and both are marked as required. `ZOOM_SDK_KEY` is the SDK signing identity. `ZOOM_SDK_SECRET` is the server-side signing secret. A developer finds the pair in the same place: Zoom Marketplace -> Meeting SDK app -> App Credentials.

Not every variable carries an unconditional requirement. `ZOOM_MEETING_PASSWORD`, which holds the meeting passcode, is marked "Conditional". Its value is read from the Zoom invite details or retrieved through the Meetings API, not from the App Credentials page.

The reference ends with notes on handling. Signing logic is to be kept outside the Unreal client, which matches the description of `ZOOM_SDK_SECRET` as a server-side secret. Local config values should be treated as development-only, and secrets should not be committed.